**Does `auto` just mean "ask me sometimes"?**

*I read `auto` as a lighter approval prompt: either the call goes through or I get asked. Am I missing a case? And is there a charge?*

You're missing denial. Under the `auto` permission policy in Claude Managed Agents (beta), the server determines one of three results for a tool call:

1. It allows the call, which proceeds without your approval.
2. It denies the call. The session keeps running, and your client can't override the denial.
3. It asks you, and the call waits for your approval.

As for cost, the checks that `auto` performs aren't billed on Anthropic-hosted Claude Managed Agents. Because the first result involves no person, choose `always_ask` when someone must approve every call.